**I was going to manage per-workspace access on Claude Platform on AWS by adding and removing users from each workspace. Is that the right model?**

No. Workspace member management isn't available on Claude Platform on AWS. Access runs through AWS IAM, where workspaces are the primary resource. To grant or deny access to a specific workspace, reference its ARN (Amazon Resource Name) in an IAM policy:

```text
arn:aws:aws-external-anthropic:{region}:{account-id}:workspace/{workspace-id}
```

Filled in for a workspace in `us-west-2`, it looks like this:

```text
arn:aws:aws-external-anthropic:us-west-2:123456789012:workspace/wrkspc_01AbCdEf23GhIj
```

The last segment is the same `wrkspc_`-prefixed ID that your API calls send in the `anthropic-workspace-id` header, so you build the ARN from that ID, the workspace's region, and your AWS account ID.